**Standard tool use in the Claude API: one round trip per call**

Standard tool use in the Claude API handles each tool call as its own round trip. Claude calls a tool, the result enters Claude's context, Claude reasons about it, and only then does Claude call the next tool. When several calls are chained, both latency and token count accumulate with every step. Most of the intermediate data that passes through the context this way is never needed again.